A dog-walking marketplace awards loyalty points when a Claude Managed Agents notification reaches its Python server. One owner received the same points three times for one route plan, and the logs show three POSTs carrying identical content.

Those were retries of a single event. In Managed Agents webhooks, `event.id` is per event, not per delivery, so every retry carries the same value. That makes it the key for deduplication. After `client.beta.webhooks.unwrap()` verifies the request and returns `event`, check the ID before doing any work:

```python
if event.id in seen_event_ids:
    return "", 204
seen_event_ids.add(event.id)
```

`seen_event_ids` is the application's own record of handled IDs. A repeat is acknowledged with an empty 204 response and skipped. A new ID is recorded, and the handler goes on to process the event and grant the points once.